# Decision guide: three patterns for granting Claude Enterprise surfaces

Claude Enterprise admins decide which surfaces (the places members use Claude, such as Claude chat, Claude Cowork or Claude Code) reach each group. Two questions point to a pattern. Would the surface change this group's daily work? Does the rollout objective call for holding a surface back, either for a pilot or for a review?

**Nothing needs holding back, and only some groups need the specialized surfaces.** Choose *broad first, specialized where needed*. Every group receives the general-purpose surfaces, which are where most members get their first value. Specialized surfaces go only to groups whose daily work calls for them, so nobody spends time configuring boundaries for groups that would never use those surfaces.

**The objective calls for testing Claude with one team before members get access.** Choose *pilot, then widen*. The pilot group alone is granted the surfaces. What the organization learns from that group shapes the broad rollout, and the remaining groups wait until the objective says to widen.

**A constraint means a group must wait for a review.** Choose *phased in behind a review*. The constraint is the second half of the rollout objective. The group goes without that surface until the review clears and receives the grant at that point, so the constraint stays intact during the wait.

All three patterns work through role grants, which control access for Custom-role members. A surface must also be on organization-wide. Members on built-in roles get every surface that is on, so a role grant does not hold a surface back from them.